**`borderStyle` on a `Box`**

`borderStyle` is the prop that draws a border around a `Box`, an element in the tree returned by a Claude Code mod's `ui.render` hook. A mod is a plugin with a hooks module.

```js
borderStyle: 'round'
```

Ten names are accepted: `'single'`, `'double'`, `'round'`, `'bold'`, `'singleDouble'`, `'doubleSingle'`, `'classic'`, `'arrow'`, `'dashed'`, and `'quote'`. A `Box` whose `borderStyle` names anything else, such as `'rounded'`, draws with no border.